# Decision guide: saving a message as an MCP prompt

An MCP server can hold a saved message, called a prompt, that Claude Code and the Claude app show in a menu. People choose it there and skip the typing. Three questions settle whether to write one and how to shape its arguments, the inputs that a person fills in each time it runs.

**Is nearly the same message being sent again and again?**
That is the case a prompt fits. A team that books a meeting room every few weeks sends Claude a request in which nothing changes but the date. Retyping it invites omissions, such as forgetting to say "try 10:00, then 11:00" when 9:00 is taken. A prompt delivers the full wording every time, with the changing part inserted.

**Does each changing part have a sensible default?**
In the MCP Python SDK, every changing part is a parameter of the prompt function. If you give a parameter a default value, people may leave that argument out. If you give it none, they have to supply it. A meeting date that falls on a different day each time has no sensible default, so a `day` parameter should have none.

**Can the value be written without spaces?**
Prefer a form that can, because in Claude Code a value with a space must be wrapped in quotes.

| Value needed | Ask for |
|---|---|
| A date | A form like `2027-03-01` |
| Several words | Words joined with hyphens, like `design-review` |

A room-booking request passes all three checks with one required argument: the day, written as `2027-03-01`.